An error message during the pre-upgrade database backup of self-hosted Claude Managed Agents means stop. Whatever the error is, treat that backup as unusable, correct the cause, and take a new one before the upgrade proceeds. To be sure that a backup loads, you can test it. Pick an output file name that isn't already taken each time, on Kubernetes and Docker Compose alike, since a file with the same name gets overwritten by `age`, the tool that encrypts the dump.